The Indeed integration for Claude gives Claude three abilities, according to its Claude marketplace listing. First, Claude can search for job listings and retrieve them. Second, it can access detailed job descriptions along with their requirements. Third, it can provide users with direct job links. All three serve the integration's stated purpose of searching for jobs on Indeed.